Getting 2 entries back after asking for 1 is expected on the first page of a service account's workspace list in the Claude API. If the account lacks an explicit default-workspace membership, its implicit one (`implicit: true`) comes first, and one explicit membership may accompany it so that the endpoint can derive a pagination cursor. Code should therefore allow for as many as two items on page one when it calls List Workspaces For Service Account (`GET /v1/organizations/service_accounts/{service_account_id}/workspaces`) with `limit=1`.